anthropics/cwc-long-running-agents serves Agent SDK users as a pattern reference: its shell hooks translate one-to-one to `PreToolUse`/`Stop` callbacks. Its README suggests installing the `agent-sdk-dev` plugin to scaffold an SDK agent from inside Claude Code, then asking Claude to build an agent that implements whichever primitives the developer wants. For a hand-written starting point, it points to the autonomous-coding quickstart or the agent-sdk-workshop curriculum.